A toy company's main organization has its extra safeguards, yet a linked organization that drafts packaging copy still has no access, even though it handles no health data.

On Claude Platform, accepting the terms gives access to Enterprise Frontier Safeguards (EFS, in beta) only to organizations that don't process protected health information (PHI). To fix the gap, the admin opens the Verification Portal's **Enterprise Frontier Safeguards** page, clicks **Change** at the end, and answers the PHI question. If **Change** or the question isn't shown, the account team is the one to ask. Only Anthropic support can remove the resulting no-PHI record.

One exception is strict. A company with a Business Associate Agreement (BAA) and Legacy Zero Data Retention (ZDR) must not answer **No** for its current organization, because that organization might already hold PHI.